The `aia-generation` skill in Anthropic's claude-for-legal repository states that EU AI Act Art. 27 requires a fundamental-rights impact assessment (FRIA) for certain deployers of high-risk AI systems. It names public bodies, private entities providing public services, and certain creditworthiness and insurance-risk-assessment use cases. Claude is told to check each regime for an equivalent assessment. Where a FRIA or a regime equivalent is required, Claude flags it as a separate deliverable in the recommendation and conditions and does not treat the AI impact assessment as a substitute.